Late in the month, a language-tutoring chatbot begins failing on every message with HTTP 429. Its developer assumes students are chatting too fast, lengthens the pause between retries, and sees no improvement even during quiet hours.

On the Claude API, a 429 with error type `rate_limit_error` has two possible meanings. The first is too many requests, and that case is retryable. The second is that a monthly spend cap was reached, and that case is not retryable. Both arrive under the same status code and the same error type, so code that treats every 429 as a traffic problem will keep resending calls for nothing.

A 429 that persists at low traffic is a reason to check whether the monthly spend cap was hit. The chatbot's error handling should allow for both causes and stop retrying in the spend-cap case.